**Showing all content in a Claude Code transcript**

Users of the classic renderer in Claude Code can switch the transcript viewer, reached with `Ctrl+O`, into and out of a state that shows all content. Fullscreen rendering does not offer this toggle, so it is worth confirming the renderer by entering `/tui` without an argument. The default key is `Ctrl+E`, and the action to use when binding a different key is `transcript:toggleShowAll`.